Half of a wine shop's small engineering team works in zsh and the other half in PowerShell. They want one wiki line that gives everyone tab suggestions for `ant`, the Anthropic CLI that exposes every Claude API resource as a shell subcommand. The line works for the zsh users, but on the PowerShell machines the first argument disappears before `ant` sees it.

The cause is missing quotes. PowerShell treats a bare `@completion` as a variable and drops it. The shell completion generator should be written with the argument in quotes, followed by the name of the shell:

```sh
ant '@completion' zsh
ant '@completion' pwsh
```

Four shell names are accepted: `zsh`, `bash`, `fish` and `pwsh`. The wiki can keep the quoted form for everyone and change only the last word.